**Q: I've scoped Read to the repo path in `allowed_tools`, so does it still matter which OS account runs my scheduled review job? I was going to use my own login.**

It matters. In the Claude Cookbook scheduled repository reviewer (Claude Agent SDK, Python), reads are scoped twice. The first scope is the `allowed_tools` grant, the list of calls that run without a permission prompt, which confines `Read` to the repository's absolute path:

```python
allowed_tools=[f"Read(/{repo}/**)", "Glob", "Grep"],
```

The second scope is the job user's own file access, which reads still follow. That second scope is only as narrow as the account you pick, so run the deployment under a user whose access is limited to what the review needs.